`EvaluatedPermission` is a field read directly from the union event that a Claude Managed Agents stream returns in the Go SDK (beta), with no type switch needed. When it equals `anthropic.BetaManagedAgentsAgentEvaluatedPermissionAsk`, a tool call has paused for your decision. Two cases produce that value: the `always_ask` permission, and the `auto` permission when no determination was made.

```go
current := stream.Current()
if current.EvaluatedPermission == anthropic.BetaManagedAgentsAgentEvaluatedPermissionAsk {
    // a tool call is paused for your decision
}
```